A dream never modifies the memory store it is given. In Claude Managed Agents, where dreams are the research preview jobs on the Claude API that reorganize agent memory using past sessions, the workflow first clones the input store. The result arrives as a second, distinct output memory store. A developer can look through that output and throw it away if it disappoints, with the original still as it was.